`storage_changed_concurrently` is an error code documented for the Claude API's beta External Storage endpoints (`/v1/organizations/external_storage`), where External Storage means a bucket registered from the organization's own cloud account. It is returned with HTTP status 409 when another request changed a storage setting while this request was running. The request that receives the error leaves the setting as it is. A caller that still wants the change should read the Workspace and send the request again.